Verification of OAuth sign-in through an MCP tunnel in Claude Enterprise is a hands-on step: you connect the MCP server's connector yourself, from your own connector settings in claude.ai. Run it on a device that can reach the authorization endpoint, which is the sign-in URL that the browser loads, for example `https://sso.example.corp/authorize`. That URL is either public or on a corporate network, and when it is on a corporate network, the device has to be on that network too.